**Q: I have the ID of one specific revision of a memory in my Claude memory store. How do I fetch just that one?**

Use the Claude API's beta Retrieve a Memory Version endpoint. It is a GET request, and both the store ID and the version ID go in the URL:

```
GET /v1/memory_stores/{memory_store_id}/memory_versions/{memory_version_id}
```

What you call a revision is a memory version: one entry in a memory's history, recording a single change and who made it. The response is a single `BetaManagedAgentsMemoryVersion` object rather than a list. Because the endpoint is in beta, Anthropic's example requests include the header `anthropic-beta: agent-memory-2026-07-22` alongside `anthropic-version: 2026-10-21`.